An LLM gateway that omits its intermediate certificate and a private certificate authority (CA) that the device doesn't trust can lead to the same failure in Claude Desktop on third-party (3P). In both cases Claude Code can't locate the CA that issued the gateway's certificate. Sessions in the Claude tab then stop with the message `SSL certificate verification failed (UNABLE_TO_VERIFY_LEAF_SIGNATURE)`.